A custom tool definition in Claude Managed Agents lives in the agent's `tools` array and describes a tool that your application executes. This one has `type`, `name`, `description`, `input_schema` and `permission_policy`. Note the nesting: `permission_policy` is at the same level as `input_schema`, not inside it.

```json
{
  "tools": [
    {
      "type": "custom",
      "name": "get_weather",
      "description": "Fetch current weather for a city.",
      "input_schema": {
        "type": "object",
        "properties": {
          "city": { "type": "string", "description": "City name" }
        },
        "required": ["city"]
      },
      "permission_policy": { "type": "auto" }
    }
  ]
}
```